`POST /incidents` creates a PagerDuty incident and requires a `From:` header, per the pagerduty-api skill in Anthropic's claude-tag-plugins repository. Its body is an `incident` object with `"type":"incident"`, `title`, `urgency`, `incident_key` and a `body` of type `incident_body` holding `details`. Related objects are typed references: `service_reference`, `priority_reference`, `escalation_policy_reference`, and `user_reference` inside `assignments[].assignee`. In the shorthand below, keys without values are filled in by the caller.

```
{"incident":{"type":"incident","title","urgency":"high","service":{"id","type":"service_reference"},"priority":{"id","type":"priority_reference"},"escalation_policy":{"id","type":"escalation_policy_reference"},"assignments":[{"assignee":{"id","type":"user_reference"}}],"body":{"type":"incident_body","details"},"incident_key"}}
```